**How to handle missing and failing tools in report-pack**

Anthropic's Small Business plugin includes `report-pack`, a skill that has Claude deliver an owner's recurring report. The report draws on connectors, which link Claude to the owner's business tools. Two connector problems can come up, and the skill gives Claude a separate procedure for each.

**When the owner wants a tool that isn't connected or listed**

1. Treat the request as possible. The skill describes its named connectors as "the tested paths, not a wall."
2. Offer the `build-connector` skill, which sets up the connection.
3. Expect `build-connector` to work in a fixed order. According to `report-pack`, it looks in the connector directory first, and otherwise it connects through Zapier. It never hand-builds against a raw API.
4. Once the connection exists, use the tool as one more optional connector. It gets no special treatment, and the approval gates (the points where the owner has to sign off) apply to it just as they apply to the others.

**When a connector fails during a run**

1. Do not skip the run. A failed connector is not a reason to withhold the report.
2. Ship the pack and name the gap. The `report-builder` skill, which produces the pack, marks the metric "n/a" and names the source that is down.

The skill explains why delivery continues: a pack with one gap and a note is useful, while a silent Monday reads as the plugin being broken, and the owner stops expecting the report.